**Our copywriter wants one sentence about charges for the Linked billing sign-up flow. What are we promising customers about what lands on their Claude bill?**

Tell them that you bill their Claude organization only for the Claude usage that they and their users cause in your product. Linked billing, part of the Claude Platform OAuth beta, lets your back end charge Claude API requests to a customer who approved your app, and this statement belongs in your product before real customers link. One possible wording: "Your Claude organization pays only for the Claude usage that you and your users cause in this app." Make sure the code keeps that promise too. A request that names another linked customer's user profile bills that other customer's organization, with no error to warn you.